The style rules attached to a regional newspaper's publishing tools are obsolete now that the newsroom has dropped its print edition. The developer has no replacement text to write: Claude should keep the tools in Slack with no guidance attached.

Those tools are a Bundle, a named set of access with optional instructions, managed through the Claude Tag API, which is in beta and open only to Claude Enterprise organizations. Sending an empty string as `instructions` in the Bundle update request clears them. In Python:

```python
client = anthropic.Anthropic()

bundle = client.beta.organization.claude_tag.bundles.update(
    "capp_011CZkZjLP1cWxj5EtMmdgbq",
    instructions="",
)
```

The Enterprise Admin API key needs `write:claude_tag` for this change. Because every channel and workspace with the Bundle attached shares one text, clearing it applies to all of those places, and an instructions update reaches only sessions that start afterward.